**When the executor has no handler for region captures**

If your computer use executor never implemented zoomed captures, Claude still gets the action by default, so you have to take it away explicitly instead of answering each call with an error. You may also want the tool definition to serve as a prompt caching breakpoint. Both changes go on the `computer_toolset_20260801` entry in the request's `tools` array: `"configs": {"zoom": {"enabled": false}}` withholds the action, and `"cache_control": {"type": "ephemeral"}` sets the breakpoint at the toolset definition.